**Q: So if I run my numbers through the `creating-financial-models` skill, can I skip the financial advisor and act on the result?**

No. The `creating-financial-models` skill in Anthropic's claude-cookbooks repository states that it is "Not a substitute for professional financial advice" and that interpreting its results requires professional judgment. It attaches four further warnings. Its models are only as good as their assumptions. Past performance doesn't guarantee future results. Market conditions can change rapidly. Regulatory and tax changes may also affect the results. All six points are listed as the skill's limitations and disclaimers.